`{ type: "file", file_id: file.id }` is the `source` hash that points a Messages API content block at a file stored with the Claude Files API. In the Anthropic Ruby SDK (1.64.0 or later), `file` comes from `client.files.upload`. The hash has the same shape for both kinds of block, and only the outer `type` changes: `"document"` for a document such as a PDF, `"image"` for an image.

```ruby
{ type: "document", source: { type: "file", file_id: file.id } }
{ type: "image", source: { type: "file", file_id: file.id } }
```